**Decision guide: cloud task, Desktop task or `/loop` in Claude Code**

Claude Code has three ways to schedule recurring or one-off work. All three let you customize the schedule, so the choice turns on other questions.

**Must the work run reliably without your machine?** Choose a cloud scheduled task. It runs in the cloud, Anthropic-managed by default, needs neither your machine on nor an open session, and persists across restarts. It works from a fresh clone, so it cannot reach local files. Its connectors are configured per task, permission prompts use auto mode by default, and the shortest interval is 1 hour.

**Does the work need local files and tools?** Choose a scheduled task in Claude Code Desktop. It runs on your machine, which must be on, but no session has to be open. MCP servers come from config files and connectors, and permission prompts are configurable per task. The minimum interval is 1 minute when Claude sets the schedule and 1 hour when you use the forms.

**Do you only want quick polling during a session?** Choose `/loop`. It runs on your machine, reaches local files and allows a 1-minute interval, but both the machine and the session must stay up. MCP servers and permission prompts are inherited from the session. After a restart, it is restored on `--resume`, with exceptions.

| Need | Fits |
| :- | :- |
| Runs with the machine off | Cloud task |
| Local files, no open session | Desktop task |
| Interval under 1 hour | Desktop task set by Claude, or `/loop` |